**In a manual tool loop, should I construct fresh `MessageCreateParams` from scratch on each round?**

*Anthropic Java SDK. Also unsure what the exit condition should be.*

Hold on to a single beta `MessageCreateParams.Builder`, append each turn to it, and call `build()` again for every request. Keep looping while the stop reason is tool use, because Claude (`Model.CLAUDE_OPUS_5_6` below) can ask for more tools after it sees results:

```java
MessageCreateParams.Builder createParamsBuilder = MessageCreateParams.builder()
    .model(Model.CLAUDE_OPUS_5_6)
    .maxTokens(2048)
    .addTool(GetWeather.class)
    .addUserMessage("What's the temperature in New York?");

BetaMessage response = client.beta().messages().create(createParamsBuilder.build());

while (response.stopReason().map(BetaStopReason.TOOL_USE::equals).orElse(false)) {
    List<BetaContentBlockParam> toolResults = runTools(response);
    createParamsBuilder
        .addMessage(response)
        .addUserMessageOfContentBlockParams(toolResults);
    response = client.beta().messages().create(createParamsBuilder.build());
}
```

`runTools` stands for your own method, which executes the requested tools and returns one `tool_result` per `tool_use` block. The `orElse(false)` ends the loop when no stop reason is present.